A language-learning app is about to launch in schools, and its developer wonders how many requests the account can send once traffic grows. On the Claude API, rate limits affect how many requests an account can make, and they vary by usage tier. There are three tiers. Start has entry-level limits for getting started. Build has increased limits for growing applications. Scale has the highest standard limits and is meant for production workloads.

The developer should compare expected launch traffic with the limits of the account's tier. If even Scale falls short, the route is to contact Anthropic's sales team at https://claude.com/contact-sales, which handles limits beyond the Scale tier and custom pricing arrangements.